Writing a thin wrapper for a city tourism guide's backend, a developer wraps every stored-file identifier in an options object out of habit, then wonders what shape the Claude calls really expect.

For the Files API in the TypeScript SDK (`@anthropic-ai/sdk`), the answer is a plain string. `client.files.retrieveMetadata`, `client.files.download` and `client.files.delete` each take the file ID directly as their argument.

```typescript
import Anthropic from "@anthropic-ai/sdk";

const client = new Anthropic();
const fileId = "file_011CNha8iCJcU1wXNR6q4V8w";

const meta = await client.files.retrieveMetadata(fileId);
const response = await client.files.download(fileId);
await client.files.delete(fileId);
```

His wrapper can therefore type the parameter as `string` and pass the same value to all three methods. A file's ID is available as `id` on the upload result and on each object from `client.files.list()`. These methods need SDK 0.119.0 or later and no beta header, and are not available on Amazon Bedrock or Google Vertex AI.